`default_config` and `configs` configure the `agent_toolset_20260401` entry of a Claude Managed Agents agent (beta). The first carries defaults such as `enabled` and `permission_policy`; the second lists per-tool settings by `name`. The Python entry below disables `web_fetch` and `web_search` and selects the `auto` policy, under which a call can pause for approval. When nobody is watching the run, answer `deny`. Never answer `allow` to every paused call.

```python
toolset = {
    "type": "agent_toolset_20260401",
    "default_config": {"enabled": True, "permission_policy": {"type": "auto"}},
    "configs": [
        {"name": "web_fetch", "enabled": False},
        {"name": "web_search", "enabled": False},
    ],
}
```